Priya builds booking software for yoga studios. Her first attempt at putting it inside Claude was a shrunken copy of her website, with its own header, sidebar and login banner. Testers said it felt like leaving the chat to use another program, and they lost track of what they had asked Claude.

What she is building is an MCP App, an interactive interface that appears within Claude's conversational flow. Anthropic's design guidelines ask developers to treat such an app as an extension of the conversation instead of a separate application sitting next to it. The aim is to let people complete a meaningful task without breaking their flow. For Priya, that means dropping the website frame and showing only what the current exchange needs, such as the class the user just asked about and a way to book it.